**Q: I deleted the chat where Claude signed in to a website. That logs it out everywhere and wipes the password, doesn't it?**

It does less than that. Deleting a Claude chat clears only that chat's cloud browser. Claude Duet's browser and the built-in browser in Claude for Mac aren't cleared, and the saved login stays in your account. To end a website session, either ask Claude to sign out or take control of the browser and sign out yourself. Deleting the stored password is a separate step: open Settings > Capabilities > Saved logins, select the login, and select "Remove." Saved logins, which let Claude sign in for you in its browser, are a beta feature rolling out gradually on Pro, Max, and Ultra plans in the US.